A protocol engineer, Leila, has three ideas for her Model Context Protocol (MCP) Working Group: an internal design choice, a small addition to the specification, and a change that would break existing behavior. She assumed one round of agreement in the group would settle all of them.

In the example authority table of SEP-2149 (the Final process proposal on MCP group charters, created 2025-01-15), each idea takes a different path. Technical design within the group's scope is decided by Working Group (WG) consensus. Additive spec changes need WG consensus followed by Core Maintainer approval. Breaking or fundamental spec changes need WG consensus, then Core Maintainer approval plus wider review.

Under a charter built on that example, only Leila's first idea ends inside the group. Since the table is an example and each Working Group documents its own authority, she confirms against her group's charter.